Six study tasks for law students each map to a named skill on one Claude marketplace listing. Bar practice is handled by `bar-prep-questions`, briefing a case by `case-brief`, and getting ready for a professor's questions by `cold-call-prep`. Intake of the student's background and materials goes through `cold-start-interview`, later profile changes through `customize`, and pattern analysis of past exams through `exam-forecast`. These are the included skills shown for the Law Student plugin.